A technical writer has set a new environment variable so that Claude can batch its file reads through JavaScript, but she can't tell whether it took effect. She has been guessing from how fast replies arrive.

Claude Code says directly whether Code Mode, its experimental feature in which Claude writes JavaScript to make several tool calls at once, is active. With `CLAUDE_CODE_EXPERIMENTAL_CODE_MODE` set to `1`, Claude Code asks for confirmation before the first Code Mode session, and she selects **Yes, turn on Code Mode**. She then checks near the top of the session for this line:

```text
Code Mode (experimental) is on · this session can be resumed only with Code Mode on
```

The line confirms that Code Mode is on. It also warns her that resuming this session later requires Code Mode to be on again.